A research lab's systems administrator has a spare server and wants the lab's AI agent to run its commands there, with written rules about which files and network addresses it may touch. The OpenShell demo in Anthropic's `anthropics/claude-quickstarts` GitHub repository, at `managed-agents/self-hosted-sandboxes/openshell`, is built for that arrangement. It runs Claude Managed Agents sessions on hardware the user controls. Every session gets its own NVIDIA OpenShell sandbox, and that session's tools are confined by a policy the user writes in a file named `policy.yaml`. OpenShell is an open source runtime for agents that denies file and network access the policy does not allow. The administrator edits `policy.yaml` to set the rules, and each session the server picks up runs its tools inside a separate sandbox under them.